# Worked example: when search results disagree

The knowledge-synthesis skill in Anthropic's enterprise-search plugin (knowledge-work-plugins repository on GitHub) illustrates conflict handling with an API decision. Three results disagree: a chat discussion from Jan 10 suggested GraphQL, an email from Sarah on Jan 15 confirmed REST, and a design doc updated Jan 15 reflects REST. In the plugin's files, `~~chat`, `~~email` and `~~cloud storage` are placeholders for connected tools.

**Two ways to get it wrong.** One is to report REST and drop the GraphQL discussion without comment. The skill's rule is: "Always surface conflicts rather than silently picking one version." Presenting conflicting information without flagging the conflict is one of its anti-patterns, and so is giving uncertain information the same confidence as well-supported facts. The other mistake is to list results source by source, as in "From ~~chat: ... From ~~email: ... From ~~cloud storage: ...". Claude is told to group by topic instead.

**The skill's illustrative answer.**

```
I found conflicting information about the API approach:
- The ~~chat discussion on Jan 10 suggested GraphQL
- But Sarah's email on Jan 15 confirmed REST
- The design doc (updated Jan 15) reflects REST

The most recent sources indicate REST was the final decision,
but the earlier ~~chat discussion explored GraphQL first.
```

**How it is built.** Each conflicting source appears with its date, so every claim is attributed. The closing sentence states what the most recent sources indicate and still records what the earlier discussion explored. Items from chat, email and a document sit together under one topic. This fits the skill's summarization rules, which tell Claude to lead with the answer rather than the search process, to synthesize results into narrative rather than list them raw, and to group related items from different sources.